Scoped permissions, audit logs, and full programmatic control are the three features Anthropic names when it says its agent memory is built for enterprise deployments. Together they cover who can access stored memories, how changes are recorded, and how developers manage memories in code. All three belong to the built-in memory layer of Claude Managed Agents.